A streaming refusal, in which a safety classifier stops a Claude response in progress, can arrive after a tool call has already streamed to the app. Receiving the tool call therefore doesn't show that the response will finish without a refusal. An app should wait for the stop reason before it runs any tool that changes something.